**A colleague gets "Heads up" notes and you don't**

Sitting next to a teammate, Rafael sees a short note above her Claude Code input pointing out a tradeoff Claude had made silently. His own sessions have never shown such a note.

The notes come from "You should know", one of Claude Code's built-in mods. A built-in mod is a plugin built into Claude Code, and this one is off by default. It requires Claude Code v2.1.287 or later. Rafael turns it on by running this at the Claude Code prompt:

```text
/plugin enable cc-plugin-you-should-know@builtin
```

The command works only if the mod is listed in `/plugin`. If it is missing there, the command reports either that the plugin isn't installed in this project or that it is blocked by the organization's policy.